# Porting guide: memory options in Python, TypeScript and Go

Teams that rewrite a self-hosted worker for Claude Managed Agents (beta) in another SDK language need to translate two `EnvironmentWorker` options. These options govern how the worker syncs memory stores between the sandbox and the store. They belong wherever the worker is constructed, and a webhook handler that builds a worker counts. The `ant` CLI worker always runs with the defaults, so other values require an SDK worker.

| Purpose | Python | TypeScript | Go |
| --- | --- | --- | --- |
| Interval option | `memory_sync_interval` | `memorySyncIntervalMs` | `MemorySyncInterval` |
| 10 seconds | `10` | `10_000` | `10 * time.Second` |
| Memory support off | `None` | `null` | `-1` |
| Deletions option | `memory_sync_deletions` | `memorySyncDeletions` | `MemorySyncDeletions` |

**Interval.** The value is the shortest gap allowed between two syncs in a running session. It defaults to 15 seconds and cannot go below 5 seconds. Units differ by language, so convert the number when porting. Lower values leave other sessions with stale memories for less time and generate more memory store requests.

**Off switch.** The disabling value suits only workers whose sessions attach no stores. Such a worker downloads and syncs nothing, so a session that does have stores runs without them while its system prompt goes on describing them.

**Deletions.** This option decides whether removing a file locally also removes the memory from the store. It has no effect on uploads or downloads.

- `"enabled"`, the default, deletes after a later sync confirms the file is still gone. Go writes it as `environments.MemorySyncDeletionsEnabled`.
- `"log_only"` performs those checks and only logs the would-be deletions, which lets you observe your workers before trusting the enabled mode. In Go it is `environments.MemorySyncDeletionsLogOnly`.
- `"disabled"` leaves the store's memories undeleted in every case. The Go constant is `environments.MemorySyncDeletionsDisabled`.